Referenced files in an Agent Skill are extra documents that the Skill's main `SKILL.md` file points to, and Claude opens them only when the task needs them. The custom `pdf-processing` Skill (distinct from the pre-built `pdf` Skill) bundles a form-filling guide, `FORMS.md`, which Claude leaves unread when asked to extract and summarize a PDF's text. A request to fill out a PDF form goes differently: Claude reads the PDF Skill's instructions and then follows the reference.

```bash
cat /mnt/skills/pdf/SKILL.md
cat /mnt/skills/pdf/forms.md
```